Who should open the link? A film post-production studio uses a vendor's Claude-based subtitling tool, and the vendor asked it to apply to Anthropic. The pipeline developer is an ordinary member of the studio's Claude API organization. The head of IT administers it, but not a second organization that is already linked to it.

Neither can apply as things stand. Applying from a vendor's link in the Verification Portal, for zero data retention or Enterprise Frontier Safeguards (EFS, in beta), requires three things of the applicant:

- The Organization Admin role in the company's organization on the Claude API. An individual account can't apply.
- The Organization Admin role in each organization already linked to it in the portal.
- A sign-in with a work email address on the company's domain.

The head of IT qualifies once she also holds Organization Admin in the linked organization and signs in with her studio address.